**Our dashboard shows total signups ever and PRs merged. Both seem like solid signs the product is healthy, right?**

Not by the standards of the metrics-review skill in Anthropic's product-management plugin, which lists each as an example of a dashboard anti-pattern. Total signups ever is what the skill calls a vanity metric: a number that always goes up but does not indicate health. Total page views is its other example of one. PRs merged belongs to what the skill calls an output dashboard, one that measures team activity instead of user and business outcomes. Tickets closed is the second example it gives of such activity.